MCP tunnels in claude.ai let an organization add a private Model Context Protocol (MCP) server as a custom connector for its members. They are available only on the Claude Enterprise plan, and no other claude.ai plan includes them. Using the same server from the Messages API or Claude Managed Agents is a different setup, which requires a separate MCP tunnel on Claude Platform.